Picking an endpoint is not much of a decision for four Claude models on Amazon Bedrock, since Bedrock offers them in only one place. Whether the request names Claude Sonnet 5.6, Claude Opus 5.6, Claude Mythos 5.2 or Claude Fable 5.2, it goes to `bedrock-runtime`. The two 5.6 models carry a caveat worth rechecking: their restriction lasts only as long as Mantle has not been added for them in Anthropic's docs.